**The outbound document check in supplier-quote-request**

The outbound document check used by the supplier-quote-request skill in Claude for Manufacturing reads the sendable RFQ (request for quote) block by itself. It rejects the block if it finds any unit price, PO number or total drawn from purchase-order history, the name of any other supplier, a target price, or any rate value taken from an `MFG_*` variable or the plant profile. The check is described in `shared/secret-config.md`.